Material for learning and formats optimized for an AI model to take in are kept in separate groups on Claude Platform. The API primer for Claude ingestion and llms.txt fall under "Resources for AI ingestion". Quickstarts, Courses, the Claude Cookbook, the Use case guides and the Glossary fall under "Learning resources". The page that arranges its links in these two groups is called "Additional resources".